**What shape does a memory path need? I'd like to use something like `notes/../todo`.**

That value breaks two rules. In the Claude API's beta memory stores, a memory path starts with `/`, and none of its segments can be `.` or `..`. Segments can't be empty either, which rules out `/notes//todo`. A path has 1 to 20 segments and a minimum length of 2, and it must match this pattern:

```
^(/[^/ ]+)+$
```

The pattern also excludes spaces. A value such as `/notes/todo` fits. Paths are case-sensitive, so `/notes/todo` and `/Notes/todo` are different paths. Check these rules before sending `path` to the Update a Memory endpoint.